# Questions and answers: thinking, model switches, and compaction in Claude Code

**Does `CLAUDE_CODE_DISABLE_THINKING=1` stop the model from thinking?**
Not necessarily. It makes Claude Code drop the `thinking` parameter from the API requests for the main conversation's turns, subagent turns, and the compaction summary, so that proxies and gateways that reject the parameter can be used. A model that thinks by default may still do so. To explicitly disable extended thinking on the Anthropic API, set `MAX_THINKING_TOKENS=0` instead.

**How is the `ultrathink` keyword turned off?**
Set `CLAUDE_CODE_DISABLE_ULTRATHINK=1` in Claude Code v2.1.316 or later.

**What does `CLAUDE_CODE_DISABLE_REPLAYED_THINKING_PROBE` control?**
It controls a pair of retries. After a `400` or `422` that it doesn't recognize, Claude Code can resend the request as it was, and then resend it without the thinking blocks of earlier turns. These retries don't occur on a direct connection to the Claude API. Setting the variable to `1` in v2.1.334 or later disables both of them.

**Can Claude Code be kept from changing models after a safety classifier flags a request?**
Yes. `CLAUDE_CODE_DISABLE_REFUSAL_FALLBACK=1` turns off that automatic model switch. The `switchModelsOnFlag` setting controls the same behavior.

**Why does a session on a gateway alias compact at an unexpected point?**
For a model ID that it doesn't recognize, such as an LLM gateway alias, Claude Code compacts at the context window that it assumes for the ID. `CLAUDE_CODE_DISABLE_UNKNOWN_MODEL_WINDOW_ENFORCEMENT=1` (v2.1.223 or later) skips that proactive auto-compaction, while `CLAUDE_CODE_MAX_CONTEXT_TOKENS` can correct the assumed window instead.

```bash
export CLAUDE_CODE_DISABLE_UNKNOWN_MODEL_WINDOW_ENFORCEMENT=1
claude
```